Kwame is stress-testing a data-export MCP server. One large result appears as unformatted text, a complicated validation pattern is labelled unverified, and the recorded body of a long stream stops short. He suspects his server is sending broken data.

These are limits that MCP Inspector v2 places on work whose size a server controls:

* **Schema patterns** from a server are checked with a linear-time matcher under per-pattern and per-schema limits. A pattern beyond those limits is reported as unverified.
* **Pretty-printing** in the content viewer is capped, and a payload over 256 KiB is shown unformatted.
* **The Network log** caps the body it records for a streamed response, so a server that streams without end cannot exhaust the web backend's memory.

Each of Kwame's three symptoms matches one of these bounds, which exist because the Inspector treats servers under test as untrusted input.